Internet Identity is what lets Claude act on a user's behalf in ICP MCP, the integration that connects Claude to Internet Computer (ICP) applications. The Claude marketplace listing for ICP MCP says that Claude does this using the user's app-specific identity. The listing also sets a condition on the app side: existing Internet Computer apps must explicitly enable agent access.